**Nothing follows the edit**

An Admin updates a live app in the Claude Console and expects a domain check, a prompt to confirm, or a wait for Anthropic's review. None of the three arrives if Anthropic invoices the organization for its API usage and the organization doesn't buy prepaid credits. For such a Linked billing app, in the Claude Platform OAuth beta, the edit is stored by a click on **Save changes** or by the upload or removal of a logo. This handling is specific to invoiced billing.